Priya, a freelance data analyst, has her Claude API key ready and is copying a LlamaIndex image example into her own notebook. She looks at the line that creates the model object, sees no argument for a key, and wonders where hers is supposed to go.

In the Claude Cookbook "Multi-modal" notebook, published March 8, 2024, the key travels through an environment variable named `ANTHROPIC_API_KEY`. The Python code sets it near the top, before `AnthropicMultiModal` (LlamaIndex's class for sending images and text to Anthropic models) is created:

```python
import os
os.environ["ANTHROPIC_API_KEY"] = "YOUR Claude API KEY"

from llama_index.multi_modal_llms.anthropic import AnthropicMultiModal
anthropic_mm_llm = AnthropicMultiModal(max_tokens=300)
```

Priya replaces the placeholder string with her real key and keeps the notebook's order: variable first, model object second. The constructor call in the notebook passes only `max_tokens`.